**Checking Omit resource parameter on a device**

**Omit resource parameter** stops Claude Desktop from sending the OAuth `resource` parameter for a managed MCP server. To verify it, use a device where the server isn't connected yet. Open **Plugins**, click **Add** next to the server under **From your organization**, and wait for sign-in to open in the system browser. The `opening authorize URL` line of `main.log` should record:

```
resourceParameter: 'not sent: oauth.omitResource is true for this server'
```

Another value, or no `resourceParameter`, means the setting isn't applied. Restart Claude Desktop to pick up the configuration update, and compare its version with the release that the configuration changelog lists for `omitResource`.